Priya's Claude Code mod counts tool calls and reports the total through a `/tally` command. She wants proof that the count is right without real shell commands running on her laptop.

A test for `claude plugin test` does this with a stub, a hook that answers in Claude Code's place:

```typescript
import { expect, test } from 'claude-code/testing'

test('/tally reports the tool calls the mod has seen', async ($, on) => {
  on('tool.call', () => ({ result: 'ok' }))

  await $.tool.call({ tool: 'Bash', command: 'ls' })
  await $.tool.call({ tool: 'Read', file_path: 'README.md' })

  const answer = await $.command.run({ command: 'tally', args: '' })
  expect(answer.text).toBe('Claude has made 2 tool calls since this mod loaded')
})
```

Each `$.tool.call` goes through the mod's `tool.call` hook, which adds one to its count and passes the call on to the stub. No `ls` runs and no file is read. `$.command.run` then reaches the mod's `command.run` hook, and `answer` is the object that hook returned.